Three calls in a radio station's playout tooling set how random Claude's wording is, and the engineer upgrading to the `anthropic` Python SDK 1.x must rule on each. That release removes the `temperature`, `top_p` and `top_k` arguments, and deletion is the default.

The first call writes show blurbs with a value nobody can explain, so it is deleted. The second compares two temperatures for jingle copy on `claude-sonnet-4-6` under API version `2023-06-01`. An A/B test, like a documented determinism requirement, is visible dependence, and Claude Sonnet 4.6 accepts the setting, so it moves to `extra_body={"temperature": 0.2}` with each arm's value.

The third call also depends on its setting but pins a model that its platform has retired. It needs a replacement model first, and the replacement decides the outcome: Opus 4.6 accepts the setting, while Opus 4.7 and later return a 400.